A shared helper that sets one thinking-off value for every Claude model breaks if that value is the one meant for Claude Sonnet 5.5. No other model on the Claude API accepts it, and each rejects the request with status 400. Choose the thinking type per model, sending each one a value that it supports. The Sonnet 5.5-only type is `"between_tools"`, and the rejection names it:

```text
"thinking.type.between_tools" is not supported for this model.
```